`fallbackText` is what the web adapter of Vercel's Chat SDK sends in place of a card, because in v1 that adapter has no card renderer. Slack and Teams do not need it: there the card's JSX renders natively, as Block Kit on Slack and as Adaptive Cards on Teams. The Chat SDK × Claude Managed Agents quickstart, which runs in the browser, sets its `fallbackText` to a fenced ` ```card ` block containing JSON. The page code in `web/app.tsx` draws that fence as a styled card.